**Side by side: two legal-drafting harnesses moving to Claude Fable 5.2**

Claude Fable 5.2 has preserved thinking: the Claude API recomputes a record of the top-level `system` prompt, the set of `tools` and every message before a `thinking` block, using what the client sent, and that record has to match the block's `signature`. Two teams with similar products meet this check very differently.

| Design choice | Harness A | Harness B |
|---|---|---|
| System prompt | Sent unchanged on every request | Re-rendered from a template each time |
| Tools | Same set throughout | List grows when a citation plugin connects |
| History storage | Replays what was sent | Converts to the app's own message types and back, losing detail |
| Long conversations | API threshold compaction and context editing | Summarizes and truncates on the client |

**Harness A** was made append-only some time ago for the sake of prompt caching. It pays nothing extra now, because caching and preserved thinking ask for very nearly the same discipline: nothing already sent changes, even indirectly. Its handling of long conversations is safe too. The check looks at the conversation as the client sent it, so the API's own threshold compaction and context editing never count as edits.

**Harness B** has four problems. Its engineers never meant to edit history in the first three rows, yet a re-rendered prompt, a growing tool list and a lossy round trip each alter something the API already received. The fourth row is a direct rewrite: client-side compaction and truncation replace earlier turns, and the thinking blocks after the rewritten part stop matching.